To load labeled counterparties back into TRES Finance, a user needs a sheet shaped like the TRES contacts import template, with the columns Contact Name, Contact Address and Contact Tag. The TRES Finance plugin for Claude Code builds a sheet with precisely those three columns through its tres-export-3rd-party-contacts skill, which places it in a workbook tab named "Contacts".